**How to build a conversation starter from Common Room contact signals**

The contact-research skill in the partner-built Common Room plugin for Claude includes a Contact Signals Interpretation Guide. According to the guide, a strong conversation starter does four things: it references something specific, shows homework, opens a door without forcing one, and connects to value. The steps below combine that standard with the guide's readings of activity signals, meaning actions that a contact has taken.

1. **Look for engagement.** A community post or reply means that the contact has a question, problem or idea, and the guide rates it a high engagement signal. An event registration or attendance is a strong engagement and intent signal.

2. **Collect the detail behind the signal.** If the contact visited documentation, they are researching a specific area, and the guide says to note which pages. If the contact logged in to the product, they are an active user, and the guide says to check how frequent and how recent the logins are.

3. **Start from a template.** The guide offers two, with bracketed placeholders to fill in. One builds on a community question:

   > "I saw your question in the community about [topic] — we just released a feature that addresses exactly that. Would it be useful to walk through it?"

   The other builds on a rise in the team's usage:

   > "Your team's usage of [feature] jumped last month — curious if you're running into [common blocker] at that stage."

4. **Check the draft against the four criteria.** Confirm that it names something specific, shows homework, leaves the contact free to decline, and ties back to value.